**Decision Guide: Should This Element Get Color?**

The funding-digest skill in S&P Global's partner-built plugin (anthropics/financial-services repository) produces a one-slide summary of funding rounds. Its default look is black, white and gray, in the style of a high-end financial brief. These questions decide when color is allowed.

**Is the color purely decorative?** Background fills, accent bars and gradients stay uncolored. Color must either carry meaning or be something readers expect, such as a company logo.

**Does the data show a down round or another negative signal?** A down round is one priced below the prior valuation. Muted red `C0392B` marks it, but only as a small dot, a tag or a single highlighted word, never as a fill or background. In Key Takeaways, a negative line may start with a small red dot, and other lines have no color. In the Top Deals table, a small red text tag "(↓ down)" may sit next to the amount. Table cells get no colored fills: the header row is near-black `1A1A1A` with white text, and rows alternate `F5F5F5` and `FFFFFF`.

**Is a metric a standout positive?** A new unicorn or an outsized round may get muted green `2E7D32`, used just as sparingly.

**Is a stat card number surprising or extreme?** At 3x normal volume or for a record deal, a small colored dot or underline may go beside that one number. Otherwise the card keeps its `F5F5F5` fill and thin `D0D0D0` border, without shadow or color fill.

**Is a company logo missing?** Each of the 3–5 takeaways starts with a logo about 0.35" tall. The fallback is a gray circle holding the company initial in white, not a colored circle.

**Does nothing qualify?** Then the skill says to use no color indicator at all. A fully monochrome slide is correct.